Board meetings, deal reviews and vendor calls scheduled for today may need legal preparation, and contract expirations, filing deadlines and response deadlines may fall within the week. Finding these on a user's calendar, along with recurring legal team syncs, is one step of the morning summary run by `/brief daily`. The instruction belongs to the `/brief` skill in the legal plugin of Anthropic's anthropics/knowledge-work-plugins repository, and it applies only when a calendar is connected.